**Q: We moved from Claude Opus 4.6 to Claude Opus 4.7 and our thinking blocks came back empty. Did something break?**

Nothing broke; the default changed. The `thinking.display` field in the Claude API sets which text thinking blocks hold. It defaults to `"summarized"` (summary text) on Claude Opus 4.6, Sonnet 4.6, Opus 4.5 and Haiku 4.5.

It defaults to `"omitted"` (empty blocks) on Claude Opus 4.7, Opus 4.8, Opus 5, Opus 5.5 and Opus 5.6; Sonnet 5, 5.5 and 5.6; Haiku 5.5; Fable 5, 5.1 and 5.2; Mythos 5, 5.1 and 5.2; and Mythos Preview.

To see summaries on Claude Opus 4.7, ask for them in the request:

```json
"thinking": {"type": "adaptive", "display": "summarized"}
```

Changing `display` doesn't affect what Claude generates or what you're billed.